**Q: I'm running Claude Code as root in a Linux container and get the error below. It's isolated, so how do I let Claude run on its own?**

```text
--dangerously-skip-permissions cannot be used with root/sudo privileges for security reasons
```

On Linux and macOS, that message means you started or allowed `bypassPermissions` mode as root or under `sudo`. Start Claude Code again as a non-root user.

To run autonomously in a container, use the dev container configuration, which runs Claude Code as a non-root user. Because `bypassPermissions` disables most prompts and safety checks, keep it to isolated environments such as containers, VMs, or dev containers without internet access.